**403s from reused signatures, and other retry limits in anthropic-sdk-ruby**

Twice, the Anthropic Ruby SDK shipped a bug in which a signature was reused across retries and produced 403 errors, as its CLAUDE.md records. Each attempt needs a signature over exactly the bytes it sends, which means turning enumerable or multipart bodies into concrete bytes beforehand; a body already encoded is passed through by `encode_content`. Pipes cannot be rewound, so a body holding an `IO` is deliberately never retried, a decision made in `can_retry`. The per-attempt signing rule governs the SDK's SigV4 clients.